**Q: I've run a security team for years, and my read is that even with Claude Mythos we'd still need our own engineers signing off on every patch. Does Anthropic see it the same way?**

It does. In its November 30, 2026 announcement of Claude Mythos 5.2 in AWS GovCloud (US), Anthropic said that Mythos can find vulnerabilities and draft fixes, but that three jobs take people who know their systems: verifying the findings, deciding what matters most and approving each fix. Anthropic also expects this human workload to grow along with the volume of findings, and it advises IT leaders to plan for more validation and remediation capacity as discovery speeds up.